Scheduled tasks are a Claude Cowork feature for delegating work that repeats. You describe the job a single time, and Claude runs it automatically on a recurring basis or whenever you trigger it on demand. Each run delivers a finished output, such as a report, a briefing, or a summary, so you no longer start the same task from scratch. The feature is part of every paid Claude plan: Pro, Max, Ultra, Team, and Enterprise.